A craft brewery has its own batch-costing procedure, written up as a set of steps plus a script. The developer of its planning tool wants Claude to follow that procedure, and none of Anthropic's ready-made document packages contains it.

A custom Agent Skill is the fit: a folder of instructions, scripts, and resources that the developer uploads and manages through the Skills API. Custom Skills are private to the developer's workspace. They carry generated IDs such as `skill_01AbCdEfGhIjKlMnOpQrStUv`, unlike the short names (`pdf`, `xlsx`) of Anthropic Skills, and their `type` value is `custom`.

In a Python Messages API call, the brewery passes its own generated ID in this shape:

```python
container={
    "skills": [{"type": "custom", "skill_id": "skill_01AbCdEfGhIjKlMnOpQrStUv", "version": "latest"}]
},
tools=[{"type": "code_execution_20250825", "name": "code_execution"}],
```

Custom Skills need the code execution tool just as Anthropic's do.